**Can my organization read plugin marketplaces by API?**

The answer depends on the type of organization. A Claude Platform (Claude Console) organization cannot. An organization with HIPAA readiness turned on cannot either. Only Claude Enterprise organizations outside that HIPAA exception have programmatic access. The interface governed by these rules is the Plugins API of the Claude API, whose endpoints include `GET /v1/organizations/plugin_marketplaces` for listing the marketplaces that Plugins live in.